**Before pasting a password or bank detail into Claude**

A password, a private login credential, a credit card number, an SSN, bank account details, a health record, medical information, or a confidential business or personal document all deserve a second thought before they go into a chat. That advice stands even though Anthropic protects data that users share to help improve Claude. It is Anthropic's recommendation to be mindful about sensitive information, addressed to people on Claude Free, Pro or Max and to Claude Code users with those accounts.